An agent in Claude Managed Agents that can get hold of your API credentials is able to approve a custom tool call that it made itself, so those credentials have to stay beyond its reach. The exposure comes from how approvals are consumed on the client. Whichever `user.tool_confirmation` arrives first for a call is the one acted on, whether your event loop or another party sent it. That first-confirmation behavior belongs to the SDK session tool runner in Python, TypeScript and Go.